**Q: I updated Node under `Programs\nodejs`, and now my srt sandbox on Windows can't read `node.exe`. Starting a new session changes nothing. What's going on?**

The Anthropic Sandbox Runtime's Windows (alpha) profile read grant gives access to some directories child by child. Anything created or replaced later directly in one of them is unreadable until the grant runs again. That covers your updated `node.exe`, a new tool under `%LOCALAPPDATA%\Programs`, or a new shim in `%LOCALAPPDATA%\pnpm`.

Close every sandbox session first, then run `/sandbox install`, `windows-install`, `grantWindowsProfileRead()` or:

```
srt-win profile grant
```

A new session doesn't help because `initialize()` re-runs the grant only when its state is outdated or incomplete, and a grant missing such items still reads as current.